**What does an Agent Skill physically look like, and why can it do more than a long prompt to Claude?**

An Agent Skill is a directory. It contains instructions, executable code and reference materials, arranged much like the onboarding guide you would prepare for a new team member.

This form is possible because Claude operates in a virtual machine (VM) with filesystem access. Skills use that VM environment to provide capabilities beyond what prompts alone can offer. As an example, a `pdf-processing/` directory could hold `SKILL.md` with the main instructions, `REFERENCE.md` with a detailed API reference, and `scripts/fill_form.py`, a utility script that Claude runs using bash.